Four people take turns recording decisions for a customer support department, and the log shows it: one writes paragraphs, another writes bullets, and a third forgets who signed off. Fatima, the department head, has been reformatting entries by hand.

She built a custom skill in Claude Cowork called /decision-log, a saved version of the task that runs with her standards. The skill carries three things: the entry format, the sign-off rules and the log location. Sharing it with her teammates lets anyone on the team turn a thread into a log entry the same way. Whoever captures the next decision runs /decision-log, and the running log stays consistent no matter which of them did it.